During a security review, an architect asks which protections the vendor will still supply after tools move in-house. For an agent whose bash and file operations run on company hardware, four answers are "no": a leaked environment key gets no fast revocation, the image and its supply chain get no verification, tools inside the container get no Anthropic-provided sandboxing, and output that has reached company systems gets no retention enforcement. Those are the stated limits on Anthropic for self-hosted sandboxes in Claude Managed Agents.